Players of an indie synthesizer plugin report crackles and crashes on GitHub, and a bot asks each of them for their host software version. The maintainer wants the bot to read issues and comment, and wants nothing new to appear in its reach when the server gains features.

An allowlist on the `mcp_toolset` does this in Claude Managed Agents, using the beta MCP (Model Context Protocol) connector. All of a server's tools are enabled by default, so the maintainer flips the default and names the exceptions:

```json
{
  "type": "mcp_toolset",
  "mcp_server_name": "github",
  "default_config": { "enabled": false },
  "configs": [
    { "name": "get_issue", "enabled": true },
    { "name": "add_issue_comment", "enabled": true }
  ]
}
```

Tools that the server's operator adds later stay off until the maintainer reviews them and adds an entry. The same pattern suits any server with many tools of which few are needed.